Extra letters and a small `+2` show up beside Amara's cursor while she types `run the tests, then /com` in Claude Code. She's a student, new to terminals, and wonders whether her display is glitching.

The display is fine. Outside fullscreen rendering, this is how Claude Code completes a command name in the middle of a prompt. The extra letters are ghost text: the rest of the top matching command, shown at the cursor. A count such as `+2` appears when more commands match what she has typed.

`Tab` is the key to act on it. When only one command matches, `Tab` inserts it. When several match, `Tab` opens the list, and Amara picks a row with the arrow keys and confirms it with `Enter`. In fullscreen rendering the matches instead open as a list while she types.